The MIT License and the Apache License each appear as the full entry for two tools in the "License Information" list of the PDF skill's advanced reference, REFERENCE.md, which belongs to the research-agent demo in anthropics/claude-agent-sdk-demos. The Apache License entries are those for qpdf and pdfjs-dist. The two tools marked with the MIT License are pdfplumber and pdf-lib.